In the Claude Messages API, a thinking title is a brief status line that names what Claude is working on at that point in its reasoning, for example "Outlining the provisioning and replication setup step." Titles are streamed while the thinking is still under way, so an interface has something to show as progress during long reasoning. The feature is in beta. A request receives titles when it streams, sets `thinking.display` to `"titles"`, and sends the `thinking-display-titles-2026-12-01` beta.